In Claude Managed Agents (beta), `injection_location` is an optional object on a vault credential of type `environment_variable`. Such a credential keeps an opaque placeholder in the sandbox and swaps in the real secret when a request leaves. The `injection_location` object sits inside `auth`, next to `networking`, and holds two booleans: `header` for request headers and `body` for the request body. Together they decide which parts of an outbound request receive the real secret. The Java and PHP SDKs spell the field `injectionLocation`, and the C# and Go SDKs spell it `InjectionLocation`.